**Showing which business lines drive growth**

Equity analysts need to see which business lines are driving a company's growth. The S&P Global tear-sheet skill answers that need with a table alone, listing each segment with its revenue in $M, its share of the total and its year-over-year growth, and adding no paragraph of commentary. When the tools supply no segment data, nothing appears in its place, not even an empty or placeholder table. The equity research template names this part Revenue & Segment Breakdown.